A designer who also writes front-end code is adjusting colors and spacing in a school's enrollment portal built with Vaadin. He makes many small changes in an afternoon and tends to forget to go back and confirm that each one uses the application's theme properly.

The Vaadin plugin for Claude has a feature aimed at this moment. According to its Claude marketplace listing, the plugin "Checks theme usage automatically after styling edits." The trigger is a styling edit, and the thing examined is how the theme is used. Because the check is automatic, he does not have to ask for it after each change. The listing also names skills for Aura theming and visual design, which relate to the same kind of work on an application's appearance.